With mid-conversation tool changes, a beta capability of the Claude Messages API, the set of tools the model can use varies between turns while the cached prefix stays intact. The full tool set is declared up front in `tools`, and that array is left unchanged. A `tool_addition` block offers a tool and a `tool_removal` block withdraws one, both inside a `role: "system"` message. Requests need one beta header, `inline-tools-2026-09-15` or `mid-conversation-tool-changes-2026-07-01`, depending on the platform. Supported models are those that accept mid-conversation system messages, `claude-opus-5-6` among them.